**Q: What does the per-entry output of privilege-log-review look like?**

Step 2 of the privilege-log-review skill in Anthropic's claude-for-legal litigation-legal plugin goes through the log entry by entry, identifying each by entry number and Bates number (the document's identifier), in this format:

```
Entry [N] ([Bates]): [✅ Priv | ✅ Priv + ⚠️ Flag | ❌ Not priv (assessed)]
[If ✅ (no flag): one-line reason]
[If ✅ + ⚠️: keep designation; the specific question the attorney needs to answer; evidence cutting each way]
[If ❌: one-line reason — but the designation stays on the log until the attorney removes it]
```

A confidently privileged entry gets one line of reasoning. An uncertain entry keeps its designation and gets the attorney's question plus evidence on both sides. An entry assessed as not privileged gets one line too, and its designation remains until the attorney acts.